A separate rating for every stage, with no pursuit of one overall maturity score, is how Anthropic's Applied AI team teaches engineering organizations to assess their software development lifecycle. Each stage gets its own rating under this approach. How to do the stage-by-stage rating is the first of four learning topics listed for Anthropic's on-demand webinar for enterprise engineering organizations, "From Claude Code to an AI-native SDLC".